**I read there's a cap of 100 file documents when seeding a Claude Managed Agents session. That's per message, right? I've split 180 files over three messages.**

The cap applies to the whole list. When `initial_events` contains more than 100 file-sourced `document` content blocks in total, the session create request fails with 400, however they are spread across events. Three messages of 60 blocks each add up to 180, so that request is rejected. A second, separate limit concerns size: a request body over 32 MB fails with 413. The status code tells you which of these two limits you hit, although 400 has other causes too, such as a `user.define_outcome` with no `rubric`.